To refer to particular Anthropic workspaces in an AWS KMS key policy, do not use the identifier that starts with `wrkspc_`. That value is the workspace ID, and it is not the one by which the policy names workspaces. For a key used with customer-managed encryption keys (CMEK), Anthropic's feature for protecting data keys with a key you control, the value to supply is the per-workspace UUID that Anthropic issues for encryption. That UUID is called the compartment ID.